For months, a data engineer's pipeline has pointed one Claude Workspace at a fresh storage resource on each run and detached the previous one. Only one is in use at a time, yet today's attach was refused with HTTP 400.

The value in `error.details.error_code` is `storage_attach_limit_reached`, returned by the Claude API's beta Update Workspace endpoint (`POST /v1/organizations/workspaces/{workspace_id}`). External Storage is the destination that `external_storage_id` names for a Workspace's safeguards data or transcript copies. A Workspace may have 100 different External Storage resources attached over its lifetime, and this one has reached that number. Detaching does not lower the count: detached storage counts toward the limit until it is deleted. The old resources that his pipeline detached but left in existence are still taking up places among the 100.